Lena sells handmade ceramics and cannot always get to the drop-off counter before it closes. She wants to set up an order, pay for postage, and have a driver collect it, and she also needs to call off a collection when a customer changes plans.

The EasyPost plugin for Claude covers these steps with named tools. For shipments it lists `create_shipment`, `get_shipment`, and `buy_shipment`. For pickups it lists `create_pickup`, `buy_pickup`, and `cancel_pickup`. After connecting her EasyPost account, Lena can ask Claude in plain words to handle a shipment or a pickup. One caution applies: buying a label charges the payment method on her EasyPost account, and the plugin's listing says Claude displays the carrier, service, and price and asks for confirmation beforehand.